**Q: Whiteboard and annotations are separate helpers in the Zoom Video SDK for Linux, correct?**

Correct. `IZoomVideoSDKWhiteboardHelper` covers the whiteboard, while `IZoomVideoSDKAnnotationHelper` covers annotations. The Zoom plugin's Linux API reference, part of the anthropics/knowledge-work-plugins repository, lists both in its "Helpers" category.

That category also includes `IZoomVideoSDKCmdChannel` for the command channel, `IZoomVideoSDKCRCHelper` as the CRC helper, and `IZoomVideoSDKNetworkConnectionHelper` for the network connection. Of these five classes, `IZoomVideoSDKCmdChannel` is the only one whose name doesn't end in "Helper", although it is grouped with the helpers.